Kwame supports a small research lab and has been writing configuration JSON by hand in a text editor. He keeps making small mistakes in the entry that should point Claude Desktop on 3P at the lab's plugin catalog, and he would prefer a form.

The in-app configuration window of Claude Desktop has one for plugin marketplaces, which are `marketplace.json` catalogs of plugins hosted in git or over HTTPS. Kwame goes to **Plugins**, clicks **Add marketplace**, and picks one of four choices:

- **Blank**
- **GitHub repo**
- **Git URL**
- **Marketplace URL**

The form validates the entry and exports the encoded JSON for him, so he no longer has to assemble it himself. Since the lab's catalog lives in a GitHub repository, he chooses **GitHub repo**. In Claude Desktop 20.3155.0 or later, he can also click **Validate** in the entry to check the marketplace itself.